# Shift handoff: open items after signing out a Claude Enterprise member

**State at handoff.** Marco, a member of our two linked Claude Enterprise organizations (Research and Sales), reported suspicious activity on his account. I signed him out in Research with the beta Admin API method in the Python SDK, using the Research key, which has the `write:members` scope:

```python
client = anthropic.Anthropic()

user = client.beta.organization.users.sign_out("user_01AbCdEfGhIjKlMnOpQrSt")
```

**Still to do:**

1. **Repeat the call in Sales.** The Research request left the OAuth tokens for Sales working. Run the same code with the Sales organization's own key. No new lookup is needed, since a person's `id` is the same in every organization.

2. **Resend in Research after 5 minutes.** Marco says he was signing in to Claude Code when I made the call. A sign-in already under way can finish during the request or up to 5 minutes after it, and sign-ins to apps such as Claude Code don't appear in the audit log export or the Activity Feed. Check those two anyway, and send the request again if either shows him signing in after the call.

3. **Look for Enterprise Admin API keys he created.** Signing him out doesn't stop them, so any that should stop must be deleted. Start with the **Keys** section of the API settings page in claude.ai (**API** under **Organization settings**). A key missing from that list is deleted on the API keys page of admin.claude.com.

4. **Message our Research primary owner directly.** She received the same suspicious link. We can't sign her out: the API answers 400 with `cannot_sign_out_primary_owner`, and the Members page doesn't allow it for anyone in the organization. She has to sign out her own sessions from her account settings in claude.ai.